**Q: My ad platform shows daily budgets. Am I right that the ad-manager skill in Anthropic's small-business plugin converts those to monthly dollars when it asks for approval?**

Yes. The skill's Change Playbook requires the approval block, the summary shown before any ad change, to use monthly figures, because ad platforms speak in daily budgets while owners think in monthly bills. When the daily and monthly numbers differ meaningfully, both are shown. The playbook also requires absolute dollars: a percentage may appear beside the dollar amount but never in place of it. Its own budget example shows the daily change and the monthly cost together:

```
Change:      Increase daily budget on "Spring Tune-Up" from USD 60 to USD 75
Costs today: USD 1,840 a month
After:       USD 2,300 a month
```